**Q: We're building a client that reads Agent Skills and want to track extra properties the spec doesn't define, like an author. Where do those belong?**

They belong in the optional `metadata` field of the `SKILL.md` frontmatter. It is a map from string keys to string values, and clients can use it to store additional properties that the Agent Skills specification doesn't define:

```yaml
metadata:
  author: example-org
  version: "1.0"
```

Two points apply when you design your entries. Both the keys and the values are strings, so plan your properties as string pairs. It's also recommended to make your key names reasonably unique, which avoids accidental conflicts with keys that others choose. A skill with no extra properties can omit `metadata` entirely.